A wholesale florist doesn't always want the whole picture: some days she cares only about money, other days only about deals or fires to put out. The business-pulse skill in Anthropic's small-business plugin supports narrower cuts of its one-page snapshot, chosen by how she phrases the request. Saying "just cash" or "financial check" returns only Cash & Finance plus risks related to accounts receivable (AR). Asking for "pipeline only" or "deals check" returns only the Pipeline section and stalled-deal risks. With "watch list" or "anything urgent," she gets the Watch List plus all risks and no metric sections. "Quick snapshot before a call" gives only the TL;DR and the #1 Priority, with no full sections.